A watchdog script guards the bulk jobs of a greeting-card verse generator. It runs with look-only access and spots a job submitted twice. When it tries to halt the duplicate, Google Cloud returns HTTP 403.

Halting a message batch changes it, so it needs more than read access in Claude Models on Google Cloud (Anthropic managed). Three separate IAM permissions govern the batch routes that change something:

| Action | Route | Permission |
| --- | --- | --- |
| Start | `POST /v1/messages/batches` | `messageBatches.create` |
| Stop | `POST /v1/messages/batches/{message_batch_id}/cancel` | `messageBatches.cancel` |
| Remove | `DELETE /v1/messages/batches/{message_batch_id}` | `messageBatches.delete` |

The watchdog's refused call is the cancel route, and the missing permission is `messageBatches.cancel`. Its current role, `roles/claude.viewer`, has none of the three. Both `roles/claude.user` and `roles/claude.admin` have all of them. Moving the script to Claude User lets it cancel, and that role also allows it to create and delete batches.